**Q: My lab laptop runs Windows and doesn't have Conda on it. I assume that means I can't follow the scvi-tools setup from Anthropic's Bio-Research plugin?**

That assumption is mistaken. Conda is the recommended route in the plugin's scvi-tools environment reference, `environment_setup.md`, but the same file also gives a pip-only install. You create a virtual environment named `scvi-env` with Python's `venv` module, activate it, and install scvi-tools and scanpy with pip. Only the activation command differs by platform: Windows uses `scvi-env\Scripts\activate`, while Linux and Mac use `source scvi-env/bin/activate`.

```bash
python -m venv scvi-env
source scvi-env/bin/activate  # Linux/Mac
# scvi-env\Scripts\activate   # Windows

pip install scvi-tools scanpy
```